**Q: I'm assuming each quality register row in claude-for-manufacturing tracks which skill touched it last. Correct?**

Correct. The quality register record contract in the claude-for-manufacturing plugin defines two required provenance fields, and both skills that produce the row write them. `last_written_by` is a string holding either `ncr-writeup`, the skill that creates and updates the row for a nonconformance report (NCR), or `root-cause-capa`, the skill that adds the investigation fields. `last_written_at` is a timestamp with zone. In the contract's sample row, `root-cause-capa` ran after `ncr-writeup`, so the pair reads:

```yaml
last_written_by: root-cause-capa
last_written_at: 2026-08-13T15:02:00-04:00
```